**In an XML template for Claude, how do I show that a field is a percentage, or that there can be several regions? Do I need to write out every entry?**

One entry is enough. Placeholder values show each field's format, and `...` after an element signals that the element repeats. This fragment of a sales report template uses both:

```xml
<regional_performance>
    <region>
        <name>Region Name</name>
        <revenue>$0.00</revenue>
        <growth>0.0%</growth>
    </region>
    ...
</regional_performance>
```

Here `$0.00` indicates a dollar amount with two decimals, `0.0%` a percentage with one decimal, and `Region Name` a text label. The `...` marks `<region>` as repeating. A `<product>` list works the same way, with `Product Name` for the name and `0` for a unit count. Place the template in your prompt after a line such as "Structure the report like this:".